**Which of these two results do I keep?**

*`each tool_use must have a single result`. The pair is the call's very first `status: "running"` result and one more, with no Claude reply in between. Merge them?*

Don't merge in this case. For async tools in the Claude Messages API, when the older result is the call's first running result, the newer one decides the fix:

* **The newer result is final:** Remove the running result and keep the newer one alone in place of both.
* **The newer result is running too:** Keep the first result and remove the newer one. Send its output after Claude's next response.

Combining both outputs into one block is the fix for a different case, where the older result is a later progress update.